**Decision guide: CLI or SDK for Claude Managed Agents resources**

Claude Managed Agents has three resources that a developer creates: agents (the versioned definition of model, prompt and tools), environments (templates for provisioning containers) and sessions (stateful interactions with an agent). The recommended division of labor is CLI for the control plane and SDK for the data plane.

| Resource | Character | Recommended tool |
|---|---|---|
| Agent | Relatively static | `ant` CLI |
| Environment | Relatively static | `ant` CLI |
| Session | Dynamic | SDK, driven by the application |

*Does a person maintain the agent or environment?* Write it as a file, keep the file under version control, and run `ant apply` to sync it. The sync can be run by hand or from a CI pipeline.

*Must your program provision agents itself?* Call `agents.create()` in the SDK. It is the in-code counterpart of a file synced with `ant apply`, and it is intended for programmatic provisioning.

*Are you starting a unit of work?* Create a session from application code through the SDK, passing the ID of an agent that already exists. A session cannot start without an agent, whichever route produced it, because the agent is the starting point of every flow.

Choosing the SDK for provisioning does not change how often an agent should be created. An `agents.create()` call placed in a function that runs per request, per cron tick or on every script run piles up orphaned agent objects, adds create latency to each invocation and undermines versioning. Programmatic creation belongs in a setup step that runs once and persists the agent ID for later sessions.